`state.disabled.reason` is a read-only nested attribute of the Anthropic Terraform provider's `anthropic_beta_telemetry_destination` data source. It says whether a caller or the API disabled an OpenTelemetry destination, and when the API did it, it says why. Its schema has four nested attributes: `caller`, `invalid_address`, `redirect` and `sustained_failure`.

```hcl
output "disabled_reason" {
  value = data.anthropic_beta_telemetry_destination.example.state.disabled.reason
}
```